Four kinds of request fail with `400` against one type of Slack conversation in the Claude Tag API (beta, Claude Enterprise only): setting it up when it isn't yet set up, sending it settings through setup or an update, attaching a Bundle to it, and removing it. Two related requests succeed. You may detach a Bundle that a person put there, and a setup call without a settings object on an already set-up conversation returns `200` like a read. These results apply to group direct messages.